A program manager at a nonprofit already reports against her organization's own written data policy. She wants a shareable document that lines up what BigID currently shows with that policy.

In the BigID plugin for Claude, the skill `bigid-regulations-and-frameworks` produces such a document. It generates a compliance evidence report as a PDF, using live BigID MCP data; the plugin includes the official BigID MCP connector, its link to BigID's service. The report can be mapped against a named regulation, law, executive order or supervisory framework, or against an uploaded custom policy. Since her yardstick is an in-house document, she uploads it as the custom policy. Someone working to a published standard would name the regulation, law, order or framework.